Beekeepers talk through a whole year of hive inspections with an advice bot written in Rust. To keep those chats manageable, the developer filled in the request field for condensing history and assumed the library would switch on whatever else the field depends on.

It doesn't. Compaction is a beta feature of the Claude API, and in the Rust SDK (also in beta) setting a beta field never adds its header. Two setters have to appear together. `.add_beta("compact-2026-01-12")` supplies the beta header, and `.context_management(...)` supplies a configuration that holds the compaction edit, `BetaCompact20260112Edit`.

```rust
use anthropic::types::beta::messages::{
    BetaCompact20260112Edit, BetaContextManagementConfig, BetaMessageParam, MessageCreateParams,
};

let params = MessageCreateParams::new(
    "claude-opus-5-6",
    [BetaMessageParam::user("Hive two looks light.")],
    16000,
)
.add_beta("compact-2026-01-12")
.context_management(BetaContextManagementConfig::new().add_edit(BetaCompact20260112Edit::new()));
let message = client.beta().messages().create(&params).await?;
```

All four types come from `anthropic::types::beta::messages`, and the call uses the beta client.